**System prompt uses in a computer use request**

The system prompt serves two practical purposes with the Claude API computer use tool. It holds explicit tips or instructions for issues you keep encountering or tasks you know in advance. It can also ask that every batch action, meaning several tool calls in one turn, end with a screenshot. In Python:

```python
response = client.messages.create(
    model="claude-opus-5-5",
    max_tokens=4096,
    system="End each group of actions with a screenshot so you can verify the result before continuing.",
    messages=messages,
    tools=[{"type": "computer_toolset_20260801"}],
)
```